**Q: Is it true Claude Code sessions can now run on a company's own servers? When did that happen?**

Yes. On Aug 6, 2026, Anthropic announced self-hosted environments for Claude Code as a public beta. A self-hosted environment lets an organization run Claude Code sessions on its own compute, meaning infrastructure that the organization owns, instead of on Anthropic's infrastructure. The announcement carried the title "Run Claude Code sessions on your own compute." At that date the feature was offered on Team and Enterprise plans, it was off by default, and organizations using zero data retention could not use it.